**Setup failed once on the cluster we're now pulling out of our Claude Enterprise MCP tunnel. Could that leave junk behind after the Helm removal?**

It could. After deleting the install's Secrets, list what remains:

```bash
kubectl -n mcp-tunnel get pods,secrets
```

Nothing from the removed install should appear, apart from any renewal pods that stay on Argo CD. If a failed setup Job or its pods are still there, remove the Job and its objects:

```bash
kubectl delete job,sa,role,rolebinding,netpol -n mcp-tunnel \
  --field-selector metadata.name=mcp-tunnel-setup
```

Use the departing install's own cluster context, and swap in its name if it isn't `mcp-tunnel`. With Argo CD, an object that stays is freed by removing its `argocd.argoproj.io/hook-finalizer` finalizer, for example with `kubectl edit`.